**Q: How can a deal team tell which cells of a tabular-review spreadsheet a person has really checked? My guess is that there's a column for it in Excel.**

Your guess is correct. In the Excel output of the `tabular-review` skill, part of the corporate-legal plugin in Anthropic's claude-for-legal repository, the `Verified` column is the safeguard that makes the table's verification state auditable. The workbook has a `Verified` column for each data column. It is blank by default, and the reviewer marks it. According to the skill, this lets the deal team see at a glance what a human has actually checked. The cell colors show something different, the extraction state: white for answered, yellow for unclear or `needs_review`, and gray for `not_present`.